**`TaskStopOutput` in the TypeScript Agent SDK**

`TaskStopOutput` is the result type of the `TaskStop` tool in the TypeScript Agent SDK (`@anthropic-ai/claude-agent-sdk`). The tool returns it as confirmation after stopping a background task. All four fields are strings: `message`, `task_id` and `task_type` are required, while `command` is optional.

```typescript
type TaskStopOutput = {
  message: string;
  task_id: string;
  task_type: string;
  command?: string;
};
```